**`https://identity.anthropic.com/users`: which parameter must hold it?**

`https://identity.anthropic.com/users` is the issuer string that an app expects on every Sign in with Claude (beta) callback. A handler that compares against `https://auth.claude.com`, because that host sends the redirect, would reject valid sign-ins. So would a handler that compares the still-encoded text, since the match applies after URL decoding. The match must be exact, and a missing or different value means that the app stops and shows an error page. The query parameter that carries this issuer is `iss`.